The three run files `results.jsonl`, `traces/<id>_rep<k>.json` and `errors.jsonl` make up the default output layout for an eval built with `/claude-api build-eval`, the workflow for measuring a Claude-powered app. The first stores one JSON object per case. Each trace stores the complete conversation for case `<id>` on repetition (rep) `<k>`. The third is a sidecar reserved for attempts that broke down before there was any output to score. By default the runner writes them under `.claude/hillclimb/<flow>/baseline/`, where `<flow>` names the app flow being tested.